The `/ip-legal:takedown` skill in the ip-legal plugin of Anthropic's claude-for-legal repository can triage a DMCA takedown notice that the user received, through its `--respond` mode. On this receiving side the skill does not validate the sender's claim. It gives a structured read of the notice, and every authority in that read is flagged for verification by a subject-matter expert (SME).